# Troubleshooting: did my Claude Agent SDK session survive the Docker restart?

**Applies to:** the Docker tier of the Claude Cookbook notebook "Hosting your agent" (May 22, 2026), a Python Claude Agent SDK research agent served over HTTP.

**Symptom.** After `docker compose restart`, a follow-up posted to `/sessions/demo-1/messages` seems unaware of earlier turns, or you can't tell whether it is aware.

**Expected behavior.** The conversation should continue. In the notebook's run on `claude-sonnet-4-6`, the prompt "Summarize what we have discussed so far." came back after the restart with a recap of both previous exchanges. The history survived because `/data` was on a mounted volume.

**Where to look.** Open the `ResultMessage`, the JSON summary that ends each run. It has `subtype`, `duration_ms`, `duration_api_ms`, `is_error`, `num_turns`, `session_id`, `stop_reason`, `total_cost_usd`, `usage`, `result` and `structured_output`.

1. *Check that the run finished cleanly.* The healthy run showed these values:

```json
{"subtype": "success", "is_error": false, "stop_reason": "end_turn"}
```

2. *Compare `session_id` before and after.* Two identifiers are in play: `demo-1` is the name in the URL, while `session_id` is the SDK's own identifier. In the notebook the `session_id` was unchanged across the restart, evidence that the server resumed the existing session for `demo-1` rather than beginning another.
3. *Read `result`.* It repeated the complete text of the agent's final answer, so you can check the recap there without searching earlier events.
4. *Don't treat a `null` `structured_output` as a failure.* It was `null` for this plain-text reply in a successful run.

**If the identifiers differ,** confirm that the follow-up used the same URL session name and that the volume is still mounted at `/data`.